Most of Anthropic's beta agent harness needs no application when used with cloud or self-hosted sandboxes, yet part of it does call for an access request. A narrower research preview sits within the Claude Managed Agents beta, and you ask to enter it through https://claude.com/form/claude-managed-agents. Submitting that request is the way to enable the two features in the preview, which are dreaming and MCP tunnels.